**Q: I write IAM policies all day. Can I add a group condition to the trust policy of the Claude for M365 Bedrock role, or make one role per team?**

A: A group condition isn't possible, because AWS has no condition key for group membership with an OIDC identity provider. Narrow access in Microsoft Entra ID instead by requiring assignment on the enterprise application whose ID the trust policy names. Entra ID then issues tokens for that application only to the users you assign.

One role per team does not separate the teams either. Assignment limits who can get a token, not which roles that user can assume. If you create several team roles, every assigned user passes the trust policy of each role that names the application.